**Choosing where tool calls run on AWS or Google Cloud**

To keep a confirmation in your hands, a script must not be able to grant it. A script in Claude Managed Agents (beta), where async tools have the agent call tools from scripts, gains that ability once its calls can use a self-hosted worker's AWS or Google Cloud credentials. The remedy is placement. Execute tool calls where the worker's cloud credentials are out of their reach and where they can't contact the cloud metadata server either.